Priya is building an assistant that checks supplier websites for stock levels. She has started hand-writing a separate tool definition for each thing the model might do on a page: open a link, take a picture of the screen, click a button. The list keeps growing.

The Anthropic TypeScript SDK covers this in its beta API with `browser_toolset_20260801`. It is a toolset, meaning a single entry in `tools[]` that declares a whole family of member tools, including `navigate`, `screenshot` and `left_click`. Priya adds one entry instead of dozens.

When the model wants to act, each call arrives as a `tool_use` block. The block's `name` is the member, for example `navigate`, and its `toolset_name` is `'browser'`. Her code can read `toolset_name` to tell browser calls apart from her other tools, and read `name` to see which action was requested.